**Q: We got `cmek_not_ruled_out` back from a Claude API beta call. That means Anthropic has confirmed our organization uses customer-managed encryption keys, doesn't it?**

Not quite. The code `cmek_not_ruled_out` means that the request is not supported for an organization that *may* use customer-managed encryption keys (CMEK). The wording is about a possibility, not confirmed use. The error comes with HTTP status 400, and its `details` object is `BetaCMEKNotRuledOutErrorDetails`, whose `error_code` is `"cmek_not_ruled_out"`.

The Claude API's Beta reference has a different code, `cmek_operation_unsupported`, for a request that is not supported for an organization that uses customer-managed encryption keys. That one also has HTTP status 400.